Anthropic's Customer Support plugin has a fallback for users who have not connected a support platform, knowledge base, project tracker or CRM. Without these connections, it asks the user to provide context manually. It also offers frameworks and templates, which the user can fill in with their own data. The plugin belongs to the knowledge-work-plugins GitHub repository and is designed mainly for Cowork, Anthropic's agentic desktop application, though it runs in Claude Code as well.